**Customer use** covers free products as well as paid ones. When Anthropic's Verification Portal asks what an AWS account or a Google Cloud project is used for, this answer fits any product or service that people outside your business use. Charging nothing doesn't turn the account into **Internal use**, which is for assistants, coding help, or data analysis for you or your team. Answer carefully, because you need Anthropic support to change the answer later.